When a Zoom app only needs to view a user's own call history, five APIs are relevant: Get call log details, Get call history detail, Get call element, Get user's call logs and Get user's call history. The Zoom plugin's oauth skill in anthropics/knowledge-work-plugins groups these, in its reference of classic OAuth scopes, under the user-level scope `phone_call_log:read`.